Logs from a Claude API application might show that a refund tool is never discovered, even though users often write "money back". Watching which tools Claude discovers is how such a gap comes to light. The remedy is to rewrite the description with the keywords users actually use and to give the tool a clear, descriptive name. Both habits are recommended for catalogs served through the tool search tool, which loads tools on demand.